# FAQ: what gets packed into a hillclimb `report.html`

Hillclimb eval reporting, part of the Claude API skill's eval tooling, embeds run data inside `report.html`. These answers explain how that embedded copy differs from the run itself.

**Does the renderer open my run directory?**
No. An adapter reads the directory, whatever its layout, and the renderer produces the HTML. `state.json`, defined by hillclimb state schema v2, is the only handoff between them.

**The same long prompt occurs in hundreds of transcripts. Is it embedded hundreds of times?**
Not if it is at least 1 KB. Repeated strings of that size are stored a single time in a map named `strtab`, and each occurrence becomes `"\u0001S:<key>"`. `hc-adapt.js` resolves these references at load. The map belongs to the HTML embed only, so `state.json` never contains it.

**One tool call returned 60 KB. Will the report show all of it?**
It will show part of it. Tool payloads larger than 24 KB are clipped in the embed, which adds a pointer to the trace file. Follow that pointer for the rest.

**Will the adapter's warnings travel with the report when I send it to someone?**
They will not. `build-report.mjs` removes `warnings`, `errors` and `trace_stats` from the top level before it writes either `state.json` or `report.html`, since those values can hold absolute paths and filesystem error text.

**Then how do I see them?**
The adapter's `load()` returns them in memory, and they are printed to stderr only under `--check`.